Anyone who learns the URL of an unprotected room booking MCP server can book rooms with it. For that reason, sign-in should be added before the server is hosted, unless every one of its tools is safe for anyone to use. Next, the server is set to accept requests over the network, then deployed to a hosting service, and finally its URL is entered in the Claude app. These are the four ordered steps for hosting an MCP server for the Claude app.